Marta runs a small translation agency and uses Claude every day, but her chats about one long-running client are scattered among dozens of unrelated conversations about invoices, recipes and travel. She wants one place that holds that client's glossary, her rules for the work and all the related chats.

A project in Claude fits this need. Projects are self-contained workspaces, each with its own memory, chat histories, knowledge base and customized instructions. Marta can create one for the client, put the glossary in its knowledge base (the documents Claude references), write instructions for how Claude should respond, and start every client conversation inside it. Projects are suited to three things: storing knowledge Claude should reference, grouping related chats around a topic or work area, and giving team members the same shared context. Sharing with colleagues requires a Claude for Work plan (Team or Enterprise).